Infrastructure updates are changes to the systems that serve a Claude model, such as the request router, safety classifiers and sampling logic, as opposed to changes to the model's weights. Now and then, one of these updates produces minor differences in observable behavior while the model ID and weights stay the same. Since weights are fixed for a given ID, an infrastructure update is the most likely cause when a previously stable ID begins to behave unexpectedly.